**Can we scope Claude's SharePoint search to a handful of sites with a Selected permission?**

That isn't supported. The Microsoft 365 connector for Claude can't use site-specific permissioning through `*.Selected` permissions, because the search underneath it runs tenant-wide. Its two SharePoint search tools need the Microsoft Graph permissions `Sites.Read.All` and `Files.Read.All`:

- `sharepoint_search` looks through SharePoint documents and pages.
- `sharepoint_folder_search` finds SharePoint folders by name.

Both permissions are delegated, so for work or school accounts each user still reaches only content they already have permission for, and SharePoint sharing settings and folder permissions continue to apply.